**Two Entra ID differences, one about people and one about groups**

Microsoft Entra ID departs from other providers in how it identifies a person and in how it reports groups, and a self-hosted Claude Managed Agents server has a setting for each. Since the `sub` claim varies from one client application to the next, a single individual would appear as several creators unless you set `subject_claim: oid`. For role assignment, you can give people app roles in Entra ID and have the server read them where it would otherwise read groups, which is done with `groups_claim: roles`. Put both settings in the issuer entry under `auth.issuers`.